**I'm writing an inventory script that only needs to look at where our telemetry gets exported and for which workspaces. Minimum permissions?**

Three read actions cover it on Claude Platform on AWS. `ListAccountTelemetryDestinations` authorizes `GET /v1/organizations/telemetry_destinations`, which lists the destinations. `GetAccountTelemetryDestination` authorizes `GET /v1/organizations/telemetry_destinations/{id}` for a single one. `ListAccountTelemetryDestinationWorkspaces` authorizes `GET /v1/organizations/telemetry_destinations/{id}/workspaces`, the route for a destination's workspaces.

```json
{
  "Effect": "Allow",
  "Action": [
    "aws-external-anthropic:ListAccountTelemetryDestinations",
    "aws-external-anthropic:GetAccountTelemetryDestination",
    "aws-external-anthropic:ListAccountTelemetryDestinationWorkspaces"
  ],
  "Resource": "*"
}
```

All three are account-scoped, including the one with "Workspaces" in its name, so a workspace ARN has no effect on them and the resource stays `"*"`.